**Onboarding memo: how our Ruby service uses Message Batches**

Welcome to the team. Part of our service talks to the Claude API through Message Batches, where requests are submitted as a group and the replies are picked up later. This memo covers what you will meet in the Ruby SDK code.

A batch passes through three calls. `client.messages.batches.create(requests: [...])` submits it. We then call `client.messages.batches.retrieve(batch.id)` repeatedly and look at `processing_status` until the value is `:ended`. After that, `client.messages.batches.results_streaming(batch.id)` gives us the entries.

Each item in `requests` pairs a `custom_id` label with a `params` hash of message settings: the model (here a Symbol), the token limit and the conversation.

```ruby
requests = [{
  custom_id: "request-1",
  params: {
    model: :"claude-opus-5-6",
    max_tokens: 16000,
    messages: [{ role: "user", content: "Summarize climate change impacts" }]
  }
}]

batch = client.messages.batches.create(requests: requests)
```

Jobs that rely on a beta feature look slightly different. They use the `client.beta.messages.batches` namespace, and `betas:` is passed as a sibling of `requests:`. In this line, `betas` is a variable holding the betas that the job needs:

```ruby
batch = client.beta.messages.batches.create(requests: requests, betas: betas)
```

Two more calls matter when you are on support duty. To go through the existing batches, use `client.messages.batches.list.auto_paging_each`. If one was submitted by mistake and should be stopped, run `client.messages.batches.cancel(batch.id)` with its ID.